**Who does what when a custom tool has a permission policy**

Claude Managed Agents (beta) splits the work on a custom tool call between the server and your application, because the application is what executes the tool.

| Step | Done by |
| --- | --- |
| Setting `permission_policy` in the tool's definition | You |
| Evaluating the call under `auto` | The server |
| Sending `user.tool_confirmation` for an `ask` outcome | Your application |
| Running an allowed call and sending its result | Your application |

The last row holds even after an approval. A confirmation with `result` set to `"allow"` does not trigger the tool; your code runs it and returns the result.

That split explains the two prerequisites for setting a policy. An application that runs every call it sees will also run calls that were denied or are still waiting for approval, so it must act on each call's outcome first. Older tool runners and environment workers can run denied calls as well, so move to the latest SDK version beforehand.

Your wording also feeds the server's step. Under `auto`, the server relies on the tool's name and description, so the description should say what the tool changes. This Python definition does so:

```python
tools = [
    {
        "type": "custom",
        "name": "add_ticket_note",
        "description": "Add an internal note to one support ticket and return the note ID.",
        "input_schema": {
            "type": "object",
            "properties": {
                "ticket_id": {"type": "string", "description": "The ticket ID"},
                "note": {"type": "string", "description": "The text of the note"},
            },
            "required": ["ticket_id", "note"],
        },
        "permission_policy": {"type": "auto"},
    },
]

agent = client.beta.agents.create(
    name="Support Agent",
    model="claude-opus-5-6",
    tools=tools,
)
```

The description names the action (adding an internal note), its reach (one support ticket) and the return value (the note ID). Both string inputs, `ticket_id` and `note`, are required.